**`execute_with_timeout(session, command, timeout=30)`, step by step**

`execute_with_timeout(session, command, timeout=30)` is a Python helper for applications that run Claude API bash tool commands. It imports three modules, opens a one-worker thread pool, submits `session.execute_command`, and returns `future.result(timeout=timeout)`. On `concurrent.futures.TimeoutError` it kills the process group, restarts the session and returns an error string. `session` is the application's persistent shell object.

```python
import concurrent.futures
import os
import signal


def execute_with_timeout(session, command, timeout=30):
    """Run a command in the session, replacing the session if the command hangs."""
    with concurrent.futures.ThreadPoolExecutor(max_workers=1) as pool:
        future = pool.submit(session.execute_command, command)
        try:
            return future.result(timeout=timeout)
        except concurrent.futures.TimeoutError:
            # The group is the shell and every process the command started
            os.killpg(session.process.pid, signal.SIGKILL)
            session.restart()
            return f"Error: command did not finish within {timeout} seconds"
```